When an application moves to Claude Opus 5.6, Claude Opus 5.5, Claude Opus 5, Fable 5/5.1/5.2, Opus 4.8, Opus 4.7 or Claude Sonnet 5.6, leftover sampling controls make the Claude API answer with a 400 validation error. The fields to strip out are `temperature`, `top_p` and `top_k`, which these models have removed. Only Claude Sonnet 5.6 can let a default value through, and only on API versions earlier than `2026-10-21`. This request body carries none of them:

```json
{
  "model": "claude-opus-5-6",
  "max_tokens": 1024,
  "messages": [{"role": "user", "content": "Summarize this changelog."}]
}
```